Elin closes her laptop on Friday with a local agent streaming team chat messages from an MCP server. On Monday the agent reconnects and the whole weekend's messages pour in at once. She looks for a setting that delivers them in pages.

This is a known gap in the MCP Events extension as defined in SEP-3415 (created 2026-10-05): reconnect replay in push mode (`events/stream`). A client that reconnects with a stale cursor, the opaque position it resumes from, may receive a large backlog burst on the stream. Poll mode (`events/poll`) bounds results with `maxEvents` and `hasMore`, but push has no protocol-level equivalent. SEP-3415 leaves the burst to TCP backpressure, which throttles the server when Elin's client stops reading, and to server-side pacing. If bounded replay or producer-side backpressure becomes necessary, a credit-based flow control extension can be added without breaking the existing protocol.